**Why `claude plugin install` only now reports a marketplace file problem**

*Q: My old Claude Code build never printed `Failed to load marketplace configuration` when I installed plugins. The current one does. Did something change in how this gets reported?*

It did. In Claude Code versions before v2.1.246, `claude plugin install` didn't report a failure to load the marketplace configuration. That configuration is the registry file `~/.claude/plugins/known_marketplaces.json`, where Claude Code lists the plugin marketplaces you've added. From v2.1.246, the command shows the failure, so silence from an older version doesn't tell you the file was healthy.

The message means the file exists but can't be read or isn't valid JSON, which includes being empty. Open it and repair the JSON, then run the install again.